# Design note: the life of an App Attest token for Claude

This note describes how credentials behave in an app that uses `.appAttest`, the no-back-end authentication mode of Claude for Foundation Models. That package is a beta Swift library that brings Claude to Apple's Foundation Models framework on the OS 27 betas.

## Issuance

A token is obtained the first time the app uses Claude on a given device. The sequence has three steps: request a challenge from Anthropic, attest the device with Apple's `DCAppAttestService`, and exchange the verified attestation for an access token. The package automates the sequence and handles renewal, so the design budgets no work for attestation code.

## Scope and lifetime

Each token is limited to the workspace and lasts 1 hour. It permits two operations: sending messages and counting tokens. A feature that needs any other API operation can't rely on this credential.

## Identity

App Attest establishes which app is calling. It says nothing about who is holding the device, and the tokens contain no end-user identity. Any behavior that varies by user belongs in the app's own logic.

## Termination

The off switch is the app integration, the Claude Console record that registers the app and supplies its `clid_...` client ID. Revoking it cancels outstanding tokens and prevents devices from requesting more. The control is on the App integrations page: open the **More actions** menu at the end of the integration's row, select **Revoke**, and confirm.

Revocation can't be undone, and it applies to all bundle IDs in the integration. Apps registered together therefore lose access together. Recovery means creating a new integration and updating the app to carry the new client ID.